While tidying proxy logs, Anders, a network analyst at a retailer, notices Excel contacting `pivot.claude.ai`. His company sends its Claude requests to Microsoft Foundry, so he wonders whether the setup is wrong.

The traffic is expected. In all configurations of Claude's Office add-ins (Claude for M365), prompts and responses travel only to the chosen inference provider, the service that runs the model. Domains pointing to Anthropic, such as `pivot.claude.ai`, serve the add-in's interface, feature configuration and operational telemetry, not prompt or response content. Two exceptions do send content through `pivot.claude.ai`: dictation, which streams audio, and icon search in PowerPoint, which sends search words. Both are available only when users sign in with a Claude account and inference goes to `api.anthropic.com`, so neither applies to Anders's Foundry deployment.